`storage_profile_mismatch` reports that a customer-owned Amazon S3 bucket and the workspace you tried to attach it to don't agree on user profile. The Claude Admin API requires, for Enterprise Frontier Safeguards (EFS, beta), that the two have the same user profile or that both have none. The code appears in `error.details.error_code`, and the error's `message` tells you what to do.